**`AskUserQuestion` and drawings in Chat (Claude Desktop on 3P)**

`AskUserQuestion` is the tool Claude uses to present multiple-choice clarifying questions in Chat in Claude Desktop on third-party (3P). Claude can also draw charts, diagrams and question forms directly in the conversation. The frame that holds a drawing can reach at most a few public library sites, and each one only if `allowedEgressHosts` allows that site. Clicking inside a drawing can open a web link.